**A tool error that names your worktree**

During a Claude Code session isolated in a git worktree, Claude may get back a tool error that identifies the worktree and explains what to do next. This is the form a blocked call takes, whether it was a file edit targeting the main checkout, a command whose working directory resolved there, or a git redirect into it. Every refusal from Claude Code's worktree isolation checks is delivered to Claude this way.